**Q: I'm building an MCP server and one step has to happen in the user's browser. Can my server get Claude Code to open that flow?**

It can, starting with Claude Code 2.1.281, which added MCP URL-mode elicitation. With this feature, an MCP (Model Context Protocol) server can ask Claude Code to open a browser-based flow. The support applies to connections on the 2026-07-28 protocol version, so check which version your connection uses.

The release also covers servers that cannot report back. When the server has no way to confirm that the flow completed, Claude Code leaves no waiting dialog on the screen.